**A conversation about what MCP tunnels `setup` actually does**

Priya had inherited an MCP tunnel, a Claude Platform feature in research preview, and asked Tomás to explain its setup component before she touched anything.

"There are two subcommands to know," he said. "`setup init` gets a tunnel ready to use. `setup renew-cert` replaces the server certificate and does nothing else."

"What does ready to use cover?"

"Five steps. It attaches to a tunnel, or creates one if you supply no tunnel ID. It generates a CA, meaning a certificate authority, along with a server certificate. It registers the CA. It retrieves the tunnel token. Last, it writes all of that to the destination given by `--output`."

Priya noticed that registering a CA and fetching a token both involve the platform. "So it has to authenticate."

"Through Workload Identity Federation. Apart from the identity token, it reads `ANTHROPIC_FEDERATION_RULE_ID` and `ANTHROPIC_ORGANIZATION_ID`. It also reads `ANTHROPIC_WORKSPACE_ID`, which is optional."

"I see no service account variable in our environment. Was it forgotten?"

"No. The setup component works out the service account from the federation rule, so `ANTHROPIC_SERVICE_ACCOUNT_ID` isn't needed."

She moved on to the second subcommand. "When `renew-cert` makes a new certificate, does it register something too?"

"It makes no API calls at all. The CA is already stored in the output, and `renew-cert` signs the new server certificate with that stored CA."

"Then if I need a tunnel, a CA or a token, that's `init`, and if only the server certificate is running out, that's `renew-cert`."

Tomás agreed.